The investment committee at a private equity firm meets soon, and Amara, an associate, has the firm's standard Excel template for a debt-financed acquisition still sitting unfinished. She needs it completed for the presentation.

A deal of this kind is an LBO, or Leveraged Buyout. The Model Builder plugin in the Claude marketplace includes a skill called `lbo-model`, which is for completing LBO model templates in Excel. Three settings are named for its use: private equity transactions, deal materials and investment committee presentations. Amara's situation fits directly, because she already has a template and her audience is an investment committee. With Model Builder added to Claude, she asks for the LBO template to be completed. A colleague preparing deal materials for a different buyout would turn to `lbo-model` for the same reason.